For a year, a chain of bicycle shops has called the Claude API for a single purpose: its own mechanics turn scribbled repair notes into tidy work orders. Now the chain plans a sizing advisor that shoppers will chat with in its app, and the developer asks whether anything about the setup has to change.

It depends on who the requests are for. While only the company itself uses Claude, it doesn't need user profiles. The shoppers are different: they are end customers, people who use Claude through the company's product. User profiles exist for that case, because they let Anthropic separate each end customer's traffic from the company's own usage and from other customers' traffic. For the sizing advisor, the developer creates a user profile per end customer and sends that profile's ID on every request made for them.